To look up one attachment of a Claude Tag Bundle to a Slack channel or workspace from Python, gather two IDs: the target's and the Bundle's. Both are needed, and the target doesn't hold its Bundle's ID. Pass the target ID first with no keyword, then give the Bundle ID as `bundle_id`. The call, part of the beta Claude Tag API for Claude Enterprise organizations only, is `targets.retrieve`:

```python
client = anthropic.Anthropic()

target_id = "btgt_011CZkZpBv9yQd6wKhAr8MnU1CZkZwPd5fSj8tMxUr3ZcH"
bundle_id = "capp_011CZkZjLP1cWxj5EtMmdgbq"

target = client.beta.organization.claude_tag.bundles.targets.retrieve(
    target_id,
    bundle_id=bundle_id,
)
```